To learn what each region's campsite-description writer costs, a developer at an outdoor-booking site tags every request in her own database and multiplies token counts by hand. The AWS bill was no help, as it showed one combined line for Claude Platform on AWS.

The platform already groups these numbers by workspace. Usage, quotas, cost, files, batches, and Skills all roll up by workspace, and since every workspace is bound to a single AWS region, the Claude Console gives her per-region breakdowns.

Each tool has its own job. The Console's **Cost** page splits costs by model and workspace, which answers her question. AWS Cost Explorer shows the aggregated Claude Consumption Unit (CCU) line item, the combined line that she saw. Invoicing is managed by AWS Marketplace.